**I allowed a host in Claude Tag. Why doesn't my entry cover POST?**

*I added an allow rule with just `hosts` and expected omitted fields to mean "anything". Apparently not?*

Omitted fields get defaults when you add an entry, and allow entries have narrower ones than block entries. In the Claude Tag API (beta, Claude Enterprise organizations only), the defaults for a domain entry's `match` fields are:

| Field left out | Allow entry | Block entry |
| --- | --- | --- |
| `ports` | `443` | Every port |
| `methods` | `GET`, `HEAD`, `OPTIONS` | Every method |
| `path_patterns` | Every path | Every path |

Your entry therefore covers only `GET`, `HEAD` and `OPTIONS` on port 443. To include `POST`, list it in `methods` alongside the other methods you want, or send `null` for `methods` to match them all.